A Retrieval Augmented Generation (RAG) prompt to Claude can use tags to hold its two inputs. The user's question goes inside `user_question` tags, and the relevant chunks (smaller pieces of the report found by a search) go inside `financial_document` tags. Only the relevant chunks are included, not the whole report.

```
<user_question>
What risks does this company face?
</user_question>

<financial_document>
[text of the relevant chunks only]
</financial_document>
```